Only an Owner or a Primary owner in claude.ai holds the `organization:manage` permission, and that permission is what a person needs in order to configure Inference hooks. The organization itself must also be a Claude Enterprise organization, because no other kind has access to the feature. Inference hooks ask an AI security server, an HTTPS service run by the organization or its security vendor, to allow or deny governed requests.